**Q: Checking my process: with a memo from claude-for-legal's policy-redraft skill, updating the gap tracker is the last step, after approval. Correct?**

A: Yes. The before-applying checklist in the memo from Anthropic's `/regulatory-legal:policy-redraft` skill puts it last and says not to do it earlier:

```markdown
- [ ] Confirm this is the current approved version of the policy being redrafted.
- [ ] Verify the rule status and effective date (Federal Register docket, or outside counsel).
- [ ] Get the policy owner's review.
- [ ] Follow your policy-change approval process.
- [ ] Update the gap tracker when applied and approved — not before.
```

The gap tracker is the regulatory-legal plugin's record of gaps between rules and policies, and the redraft is only a proposal until those steps are done.